**New to this. What's the smallest bit of Java that actually sends Claude a prompt?**

With the Anthropic Java SDK, you create a client, describe the request in a `MessageCreateParams` object, and hand that object to the client's messages service:

```java
AnthropicClient client = AnthropicOkHttpClient.fromEnv();

MessageCreateParams params = MessageCreateParams.builder()
    .maxTokens(1024L)
    .addUserMessage("Hello, Claude")
    .model(Model.CLAUDE_OPUS_5_6)
    .build();

Message message = client.messages().create(params);
```

The builder sets a max tokens value of `1024L`, adds your prompt as a user message, and picks the model through the constant `Model.CLAUDE_OPUS_5_6`. Passing the finished parameters to `client.messages().create(params)` sends the request to the Claude API and gives you a `Message` holding the reply.